Scheduling a Claude API agent from a file takes a cron block, references to the agent and its environment, and an opening message. The schedule sits in frontmatter:

```yaml
schedule:
  type: cron
  expression: "0 3 * * *"
  timezone: America/Los_Angeles
```

Alongside it go `agent: ../agents/reviewer.md`, which reaches the API as `{type: agent, id, version}`, and `environment_id: ../environments/cloud.yaml`, which reaches it as an ID. A memory store is attached under `resources` with `path: ../memory_stores/review-notes.yaml` and `access: read_write`. Text below the frontmatter starts each session. Together these form a deployment file in `deployments/` for `ant apply` (`ant` CLI 1.30.0 or later).